**Q: Claude Code apparently ships with something called `privacy`. What exactly does it block?**

`privacy` is a built-in Claude Code mod, meaning a plugin whose behaviour lives in a hooks module. It refuses two kinds of call.

The first is a shell, file, web fetch or MCP call that holds an email address beside a word that declares who is calling, where the address is either the signed-in account's or git's. Such a call is refused with no prompt, and the purpose is to keep the address from going out as a client's identity.

The second is a call to `$.session.identity()` that a `user`-tier plugin makes on its own behalf. The `privacy` mod refuses that as well.